**I assumed the claude-api skill had one general "optimize" mode. Does it?**

*I figured cheaper and faster were basically the same project.*

They are separate projects, and the skill treats them as sibling workflows. You choose by the constraint that binds. Use `cost-optimize` when spend on the Claude API is the problem, and use `latency-optimize` when response time is the problem. The goals can pull against each other, because several cost levers add latency: batch processing most of all, and also re-running failed tasks at higher effort. If your project is held to both a budget and a response-time target, report seconds beside dollars so that neither side of the exchange is hidden.